**`supportedAgents()` and plugin reloads (TypeScript Agent SDK)**

`supportedAgents()` in the TypeScript Agent SDK keeps returning the list of subagents that was captured at initialization. Calling `reloadPlugins()` doesn't refresh that list. For the set of subagents in place after a reload, read the `agents` field of the `reloadPlugins()` response, which uses the same shape as the `supportedAgents()` result.

```typescript
// q is the Query object that query() returned
const result = await q.reloadPlugins();
console.log(result.agents);
```